Dust, an AI agent platform using Claude, lowered its costs by optimizing prompt caching. Cache reads went from about 30% to 65% of input tokens, input spend fell 22%, and overall model spend fell 18–19%. Anthropic's case study puts the saving at roughly $10K per day. That efficiency gives Dust more capacity to run agents deeper and longer instead of paying for repeated context.